The next-steps plugin presents its top suggestion in two places. It appears as the first item in the numbered list of suggested prompts above the input box, and it also appears inside the prompt box as ghost text, meaning dim text shown in the box for the user to accept. Pressing Tab takes it. Only the top suggestion is shown this way; the others are chosen by their number keys or by clicking.